Two weeks after learning he has an autoimmune illness, Devon, a high school band director, is staring at specialist notes and an imaging report full of unfamiliar terms. He wonders whether any Claude tool suits someone in his position.

The HealthEx connector, which links Claude to a person's own health records, is built for patients. Its intended users include people navigating new diagnoses or confusing medical documentation, managing chronic conditions such as diabetes or heart disease, coordinating care across multiple providers, or preparing for procedures, follow-ups or second opinions. It also suits people who want clearer explanations of labs, imaging and notes, and proactive wellness users seeking insight into their history.

Devon fits several of those groups. As a Claude Pro, Max, or Ultra user in the United States, he can connect HealthEx under Settings > Connectors in Claude.ai or the Claude Desktop App.